**Q: What's the minimum a request needs so Claude paces itself against a token allowance for a long agent run? Python SDK, Claude Sonnet 5.6.**

Two things go on a Messages API request: a `task_budget` object inside `output_config`, and the beta header `task-budgets-2026-03-13`. The feature is called task budgets, it is in beta, and Claude Sonnet 5.6 supports it. In Python the header goes in `betas`:

```python
client = anthropic.Anthropic()

with client.beta.messages.stream(
    model="claude-sonnet-5-6",
    max_tokens=128000,
    output_config={
        "task_budget": {"type": "tokens", "total": 64000},
    },
    messages=[
        {"role": "user", "content": "Audit the test suite and list flaky tests."}
    ],
    betas=["task-budgets-2026-03-13"],
) as stream:
    response = stream.get_final_message()
```

`total` covers thinking, tool calls, tool results and output across the whole agentic loop. It must be at least 20,000 tokens, and smaller values return a 400 error. The budget is advisory, so the API does not cut generation off when it runs out.